**Which Claude apps does the Enterprise IP restriction actually reach? Is Slack one of them?**

Slack isn't. The Claude Enterprise IP allowlist (beta) leaves out Claude in Slack, Claude Design, and Claude Academy. Users connecting from outside the listed IP ranges lose access to your organization in these apps:

- Claude in a browser, the desktop apps, and the mobile apps
- Claude Code, when the user signs in with a Claude account
- Claude in Chrome
- the Office add-ins
- Cowork
- Remote Tools

Connectors and artifacts inside those apps are blocked along with them. The exception is an artifact that a user has shared outside the organization, which the allowlist doesn't cover.